**An ID saved once and never refreshed**

A building-energy modeling service runs long turns with server tools, the tools that the Claude API runs for it. One response includes a `container` object. The developer stores its ID in a variable at that moment, sends it on the first continuation, and omits it afterward.

Resumable Messages, a beta feature that uses the `resumption-2026-10-08` header to continue a paused turn with a token, asks for more than that. If any response of the turn returned a `container` object, every request that resumes the turn sends a container ID, and it has to be the latest one.

The resume loop should check each response for a `container` object, overwrite the stored ID whenever one appears, and include that ID next to the resumption token on the second, third and later resuming requests as well.